**Troubleshooting: a RAG search over legal files surfaces the wrong documents**

*Symptom.* An application built on the Claude API answers questions about several hundred lease agreements through retrieval-augmented generation (RAG), the usual way to search a document collection with a large language model. The leases it retrieves are often not the ones the question is about.

*Likely cause.* Basic RAG might be insufficient when the documents are large or when retrieving exactly the right information is crucial.

*Fix.* Try summary indexed documents, an advanced form of RAG that ranks documents for retrieval more efficiently and consumes less context than traditional RAG methods. Claude first writes a concise summary of every document, then ranks how relevant each summary is to the query. The Python sketch below shows both steps; `client` is an existing Claude API client, and the prompts are illustrative.

```python
def ask(client, prompt):
    response = client.messages.create(
        model="claude-opus-5-6",
        max_tokens=16000,
        messages=[{"role": "user", "content": prompt}],
    )
    return next(block.text for block in response.content if block.type == "text")


def build_index(client, documents):
    # Step 1: one concise summary per document
    return {
        name: ask(client, f"Summarize this legal document concisely:\n\n{text}")
        for name, text in documents.items()
    }


def rank(client, index, query):
    # Step 2: rank the summaries against the query
    listing = "\n\n".join(f"{name}: {summary}" for name, summary in index.items())
    return ask(
        client,
        f"Rank these summaries by relevance to the query.\n\nQuery: {query}\n\n{listing}",
    )
```

The prompt in `rank` contains the summaries and the query, and none of the full lease texts.

*Reference code.* The summarization recipe in the Claude Cookbook (https://platform.claude.com/cookbook/capabilities-summarization-guide) devotes a section to summary indexed documents, with a code-based example, and also contains a fully implemented example of summarizing contracts with Claude.